An IT lead at a game studio, Darius, is designing a report with one row for each thing a role is allowed to do. Before choosing columns, he needs to know what a single entry looks like when it comes back from the studio's Claude Enterprise organization.

The Claude API's List RBAC Role Permissions endpoint, part of the RBAC Roles API for Claude Enterprise organizations only, returns these entries in its `data` array. Every item has three fields:

```json
{
  "action": "use",
  "resource": {
    "organization_id": "3c4f5e6d-7a8b-49c0-9d1e-2f3a4b5c6d7e",
    "type": "organization"
  },
  "type": "rbac_role_permission"
}
```

The `action` string is what the permission grants, and the `resource` object is what it applies to. The outer `type` is always `"rbac_role_permission"`, so it makes a poor column; the `type` inside `resource` is the one that names the kind of resource.